**What the Ads by Markifact Plugin Contains: A Comparison of Its Parts**

Markifact's Ads by Markifact plugin, listed in the Claude marketplace, puts Google Ads, Meta Ads, TikTok Ads, LinkedIn Ads, Microsoft Ads and 50+ platforms in Claude. Three items are included with it.

| Item | What it does | Intended use |
|---|---|---|
| Markifact | Connects to api.markifact.com | The plugin's connection |
| ads | Runs paid ads across platforms through Markifact | Reports and audits covering one or several ad platforms, among other uses |
| getting-started | Teaches how to use the Markifact plugin | Onboarding, or guidance on the plugin's workflow |

The two components differ in purpose. The ads component carries out advertising work, and its reports and audits can span a single platform or several, for example Google Ads, Meta Ads, TikTok Ads, LinkedIn Ads and Microsoft Ads. By contrast, getting-started is instructional. It covers how to discover and run marketing operations, how to select connections and accounts, and how to work with files.

Across the platforms it supports, the listing says, Markifact handles campaign and ad building, the management of budgets, bids, keywords and audiences, and reporting and auditing for PPC (pay-per-click) and paid social advertising. The listing also states the rule that governs edits to an account: "Every change waits for your approval."